Staging and production behave differently for a competitor-pricing monitor written in Python. On staging, long jobs that use server-side tools carry on to the end. In production, a turn that stops with `pause_turn` is not picked up again. The application code is identical, but production pins an older `anthropic` package.

`pause_turn` is the stop reason returned when a server-side tool hits its iteration limit. From version 1.1.0 of the `anthropic` Python SDK, the beta tool runner, `client.beta.messages.tool_runner(...)`, resumes a paused turn by itself. Earlier releases do not, which explains the gap. Moving production to 1.1.0 or later gives it the same behavior as staging.

If the monitor mirrors history from a streaming runner, it should treat `pause_turn` as a continuing turn that has no tool result, appending `runner.generate_tool_call_response()` only when the value is not `None`.